SEP-2596 (created 2026-04-17) gave the Model Context Protocol's two grandfathered features, the HTTP+SSE transport and the `includeContext` values `"thisServer"` and `"allServers"`, a three-month grace period from the date the SEP reached Final. A fresh twelve-month window was not applied, because both had been publicly deprecated well over twelve months earlier. Three months matches the shortest window that expedited removal permits. The `includeContext` values nonetheless have their earliest removal listed as following Sampling's schedule under SEP-2577.